**What Claude Fable 5 and Claude Mythos 5 read**

Claude Fable 5 and Claude Mythos 5 read thinking blocks, the reasoning sent back from earlier turns, from a fixed set of models. The set is each other, Claude Mythos Preview, Claude Opus 5, and the group made up of Claude Opus 4.8, Claude Sonnet 5, Claude Haiku 4.5, and earlier Opus, Sonnet, and Haiku models. They are also the only two destinations where a switch away from Claude Mythos Preview keeps the reasoning.